"What If the Refiner Built This" is a Claude marketplace plugin whose listing names five parts to its approach. It prices the clunky path in the user's own numbers against the better option. It aims for fewer steps, with a sensible default and clear feedback. Each old check is kept or dropped on its record. Scattered tools are folded into one. The last part listed is a short trial with the real user. Lex from SigmaStudioz made the plugin.